**Decision record: bringing our own encryption key to an EFS workspace**

**Context.** We are setting up Enterprise Frontier Safeguards (EFS), which is in beta, on Claude Models on Google Cloud (Anthropic managed). A customer-managed key is optional, and a workspace without one uses an Anthropic-managed key.

**Prerequisite.** Customer-managed keys must be turned on for the organization before we can use our own key.

**Who acts.** A cloud admin runs the Claude Console's setup file, which creates the Google Cloud Storage bucket and a key and gives Anthropic access. An Organization Admin attaches the key in the Claude Console, where the same role connects the bucket and turns on EFS for each workspace. Our reviewers handle Safety Cases afterward.

**Side effect.** Access Transparency is the record of Anthropic personnel access to the data that it covers. It turns on one workspace at a time and can't be turned off. Attaching a customer-managed key is one trigger. On this platform there are two more: turning on EFS for the workspace, and turning off Anthropic Human Review for it, which an Organization Admin can do after the EFS terms are accepted. Claude Platform has the same three triggers. Claude Platform on AWS has two, EFS and the key.

**Analysis.** In a workspace that gets EFS, Access Transparency turns on whether or not we attach a key. The key makes the difference in a workspace where neither of the other triggers has occurred, because attaching it there starts Access Transparency permanently.

**Decision.** We attach the key to EFS workspaces only.

**Follow-up.** Our Anthropic account team can tell us which organizations and workspaces have Access Transparency, so we will ask them. If we ever offer EFS to customers, different Access Transparency rules apply, and only in the organization carrying customer traffic.